At a healthcare claims processing company on Claude Enterprise, staff keep clarifying that "claims" means insurance claims. An Owner can state this once in organization instructions, which apply to everyone in chat, Claude Cowork, and Claude Code on Team and Enterprise plans. Typical uses include:

- Domain context: "claims" refers to insurance claims, not legal claims.
- Team identity: "When users ask about 'our product,' they mean Acme Cloud."
- Communication standards: "Respond in formal English. Use active voice."
- Response formatting: "Prefer concise responses under 300 words."
- Referral guidance: direct HR policy questions to an HR contact instead of giving specific policy advice.
- Data handling reminders: keep customer names, account numbers, and other personally identifiable information out of responses and generated artifacts.

The combined text must fit within 3,000 characters.